# Tracking changes to chats with `updated_at`

Incremental polling means repeatedly asking an API for records that have changed instead of fetching everything again. The Claude Compliance API supports it on List chats, `GET /v1/compliance/apps/chats`, when a request omits `user_ids[]` and sets `order_by=updated_at`. What the poller sees depends on which events move a chat's `updated_at` timestamp.

Three kinds of event update it: a new message arrives in the chat, the chat is moved into or out of a project, or the chat is deleted in claude.ai. Other edits carry no guarantee. Renaming is one such edit, so a stored copy of a chat's `name` can fall out of date without the timestamp changing.

Deletion is visible because of this rule. A chat deleted in claude.ai is returned again by the poll, and its `deleted_at` field, which is a date-time string or null, holds the time of deletion. With `deleted_at` set, the chat's `name` and `tags` are both empty.

Moving through the results relies on cursors. Each response includes `last_id`, and sending that value as `after_id` on the following request fetches the next page. Like its counterpart `first_id`, it is an opaque string. Clients should neither decode it nor draw conclusions from its contents, since the format may change without notice.

The size of a page says nothing about whether the results have ended. The `data` array can be shorter than the requested `limit`, or entirely empty, while `has_more` remains true. In that state both cursors are still set, so the poller takes `last_id` from the empty page and continues.